The Samsara MCP plugin, which connects Claude to a Samsara account, comes with two conditions in its Claude marketplace listing. First, an administrator in the user's organization must enable MCP access. Second, usage may count toward the organization's Samsara plan and AI credits. The listing words the first as a requirement and the second as a possibility, using "must" for one and "may" for the other.